**I ran `export GITHUB_TOKEN=...` in my terminal and then started Claude Code with the sandbox on. Can the commands Claude runs see that token?**

Yes. Under Claude Code's Bash sandboxing, a sandboxed shell command can reach Claude Code's environment variables by default, and that covers secrets such as `GITHUB_TOKEN` if you exported them. The sandbox does keep a default list of hidden credentials (on macOS, Linux, and WSL2, with Claude Code v2.1.341 or later), but that list consists of file locations like `~/.aws` and `~/.gnupg`. Environment variables aren't part of it. If a variable holds something that sandboxed commands shouldn't see, you have to add your own entry to protect it.